`@zoom/meetingsdk-react-native` is the npm package that wraps the Zoom Meeting SDK for React Native apps. The partner-built Zoom plugin for Claude, published in the GitHub repository anthropics/knowledge-work-plugins, covers it in the React Native setup guide of its Meeting SDK skill. Step one of that guide is installing the package:

```bash
npm install @zoom/meetingsdk-react-native
```